**Q: Does the browser-use-demo have a way to ask where the mouse pointer currently is?**

No. The Browser Automation Demo, which lives in the `browser-use-demo` folder of Anthropic's claude-quickstarts repository, does not include the `cursor_position` action. In computer use, which gives Claude general desktop control over any application, `cursor_position` is a desktop-level action that gets the current (x, y) pixel coordinate of the cursor. The demo's README names it under "Computer Use Actions Not Included", and it is the only action listed there. The browser tool does share many other actions with computer use, including `left_click`, `hover`, `type`, `key`, `screenshot`, `scroll`, `zoom` and `wait`.